An on-call engineer for a retailer's support chatbot is puzzled. Requests from one Claude API workspace are being rejected, yet the organization's limit has plenty of room and nearly all the input is read from the cache. One possible cause is a workspace limit of type `input_tokens_per_minute`. That rate limiter type counts every input token, cache reads included, so it can reject requests that read mostly from the cache while the organization's limit still has room.

The two limits can disagree because they may count differently. On current models the organization's input-token limit usually has the type `input_tokens_per_minute_cache_aware`, which does not count cache reads, and a workspace limit applies alongside it. The engineer can check the workspace's limits with this beta endpoint:

```
GET /v1/organizations/workspaces/{workspace_id}/rate_limits
```